Wizard or Admin API: both routes take identical issuer and rule values when you set up Workload Identity Federation (WIF) between a Kubernetes cluster and the Claude API. For the guided route, which produces the federation issuer, the service account and the federation rule as you step through it, open `platform.claude.com/keys/workload-identity` in the Claude Console. That address is the Workload identity page. Click **Connect workload** there, then pick the tile labeled **Kubernetes**.